A newsroom's headline-suggestion tool was written for the initial Claude API release, `2023-01-01`. After its header changes to `anthropic-version: 2023-06-01`, the loading spinner never stops, and a check meant to flag problem responses reads fields that are missing.

The spinner code waits for a closing `data: [DONE]` event in the stream. Version `2023-06-01` removed that event as unnecessary, so it never arrives. The same version changed the form of the server-sent events (SSE) used for streaming: all of them are named events, each labeled with an event name, where previously they were data-only events. The tool's stream handler should listen by event name and stop waiting for `data: [DONE]`.

The missing fields have a related cause. Version `2023-06-01` also removed the legacy `exception` and `truncated` values from responses, so the developer deletes the code that depends on them.